Retry logic that might send the same tool definition twice does no harm on the Claude API: a definition matching the one already in force has no effect. Altering the description or schema under that name is different, because the new version takes over starting at the message that carries it. One reuse is rejected outright, namely giving the name to a tool of another type, which produces a 400 error. These rules govern `tool_addition` blocks defined by value in system messages under the `inline-tools-2026-09-15` beta.